Marek, a systems administrator at a university, pulls the roster of a teaching-staff group that he knows has about 800 people. Only 500 come back, and he suspects that 300 accounts have vanished.

The shortfall comes from the page size. The Claude API's List Compliance Group Members endpoint accepts an optional `limit` query parameter that sets the maximum number of results. Its default is 500, its minimum is 1 and its maximum is 1000. Marek sent no `limit`, so the default applied. Asking for 1000 covers his group:

```bash
curl "https://api.anthropic.com/v1/compliance/groups/$GROUP_ID/members?limit=1000" \
    -H 'anthropic-version: 2026-10-21' \
    -H "Authorization: Bearer $ANTHROPIC_COMPLIANCE_API_KEY"
```

For a group larger than 1000, `limit` cannot go higher, and the remaining members come from further requests that pass the response's `next_page` token as `page`.